**Q: Can the charts and maps Claude draws in Claude Desktop on 3P pull anything from the internet? If so, from where?**

From version 20.3155.0, yes. A drawing in Claude Desktop on third-party (3P) can load code libraries, map data, and fonts from six public sites: `cdnjs.cloudflare.com`, `cdn.jsdelivr.net`, `unpkg.com`, `esm.sh`, `fonts.googleapis.com`, and `fonts.gstatic.com`.

As a rule, each site must be allowed by a non-object entry of `allowedEgressHosts`, such as `"*"`, and by your perimeter firewall. With no list, drawings in tasks and chats reach nothing, but Code sessions on a device with only the local configuration file can reach all six. With `disableNonessentialServices` set to `true`, drawings reach no site. Before 20.3155.0, the frame has no network access.